**Glossary: terms for class-based tools in the Anthropic Java SDK (beta Messages)**

**Tool class.** A top-level or `static` nested Java class from which the SDK derives a tool. Its fields define the parameters.

```java
@JsonClassDescription("Get the weather in a given location")
static class GetWeather {
    @JsonPropertyDescription("The unit of temperature")
    public Unit unit; // enum with CELSIUS and FAHRENHEIT
}
```

**`@JsonClassDescription` and `@JsonPropertyDescription`.** Jackson annotations from `com.fasterxml.jackson.annotation`. The first describes the tool, and the second describes a single parameter.

**`@JsonTypeName`.** An annotation that replaces the automatic tool name. It helps when the conversion gives an unwanted result, as when `S3Upload` becomes `s3upload`. Whatever value it holds is used exactly as typed.

**`addTool(Class<T>)`.** The method on `MessageCreateParams.Builder` that adds a tool class to the request. On the beta builder it validates the derived JSON schema by default.

**Local validation failure.** The `IllegalArgumentException` that `addTool()` throws when the derived schema contains something its check disallows. A field of type `Map` and the `minimum` keyword are two examples.

**`BetaToolUseBlock`.** A content block in which Claude asks for a tool. Its `input(Class<T>)` method parses the JSON parameters into an object of the tool class, as in `toolUseBlock.input(GetWeather.class)`.

**`contentAsJson(Object)`.** The method on `BetaToolResultBlockParam.Builder` that passes the tool's result back to Claude.

**Tool use ID.** The value of `toolUseBlock.id()`. Copying it into the result says which call the result answers.

**`BetaContentBlockParam.ofToolResult(...)`.** The wrapper that turns a built result into a content block:

```java
BetaContentBlockParam block = BetaContentBlockParam.ofToolResult(
    BetaToolResultBlockParam.builder()
        .toolUseId(toolUseBlock.id())
        .contentAsJson(result)
        .build());
```

Here `result` is the object that the application's tool returned.